**Taking tools away during one kind of task**

An editor at a technical publisher built a Claude Code skill that critiques draft chapters. It should only comment, so she filled its instructions with capitalized reminders not to change any files. She would prefer that the editing tools were simply unavailable during a critique.

Claude Code 2.1.152 (May 27, 2026) let skills and slash commands set `disallowed-tools` in their frontmatter, the metadata block at the top of the file. The field removes tools from the model while the skill is active. The editor can add `disallowed-tools` to her critique skill's frontmatter and name the tools it should not have. The removal is tied to the time the skill is active, and the same field is available to slash commands.